**Doesn't self-hosted Claude Managed Agents just fall back to local disk for the Files API if I configure nothing?**

It doesn't. `files.store.backend` (`CMA_FILES__STORE__BACKEND`) tells the server where to keep the contents of files, and it has no default. Until you set it, the Files API is off.

Four values are available, with these conditions:

- `azure`, `gcs`, and `s3` each need `store.backend: postgres`.
- `directory` is for servers on one host.

So a directory is an option, but you have to select it explicitly with `files.store.backend: directory` and give the path of an existing directory in `files.store.directory.path`. If your servers span several hosts, pick one of the three cloud backends and run the server with the Postgres store.